`message._request_id` gives Python code the request ID of a successful Claude Messages API call, directly on the top-level response object:

```python
import anthropic

client = anthropic.Anthropic()

message = client.messages.create(
    model="claude-sonnet-5",
    max_tokens=1024,
    messages=[{"role": "user", "content": "Name three rivers."}],
)
print(f"Request ID: {message._request_id}")
```

TypeScript uses the same `_request_id` name, and the Rust SDK's top-level equivalent is `request_id()`. The other languages take another route. C#, Go, Java, and PHP provide the ID through their raw-response accessors, while Ruby provides it through middleware.